The non-beta reminder form for Claude API tool loops is an ordinary `text` block. It goes in the same user message as the `tool_result` blocks, after them, and it serves applications that do not use `mid-conversation-system-clear-at-2026-08-21`.

```
{"role": "user", "content": [
  {"type": "tool_result", ...},
  {"type": "text", "text": "Reminder: list any failing checks."}
]}
```

All earlier copies stay in the history, since removing one would make the prompt cache miss from that point. Claude Sonnet 5.5 can ignore these reminders, so they should not accompany every tool result on that model.